Felix owns a video production company on a Team plan. He is happy for his editors to keep delegating tasks to Claude, but for now he wants that work to run on their own workstations instead of on remote servers. He assumed that he would have to switch the whole feature off.

Claude Cowork has a narrower control for this. On Team and Enterprise plans, sessions in the cloud, which run on Anthropic's infrastructure, have their own organization-wide toggle called "Run Cowork in the cloud" in Organization settings > Cowork (claude.ai/admin-settings/cowork). It is separate from the toggle that decides whether Cowork is available at all. On Team plans, "Run Cowork in the cloud" is on by default, and an owner can turn it off at any time. Felix turns off that toggle and leaves **Enable for your organization** on.